A local history archive wants Claude to pull text out of old newsletters, some saved digitally and some scanned. The volunteers couldn't agree on a Python library, so their instructions settle nothing: "You can use pypdf, or pdfplumber, or PyMuPDF, or pdf2image, or..."

Those instructions live in an Agent Skill, the Claude Platform format built around a `SKILL.md` file that Claude reads when it becomes relevant. A Skill should not present multiple approaches unless necessary, because a long list of choices is confusing. The better pattern is one default plus an escape hatch, a named alternative for the case that the default doesn't cover:

````markdown
Use pdfplumber for text extraction:
```python
import pdfplumber
```

For scanned PDFs requiring OCR, use pdf2image with pytesseract instead.
````

The digital newsletters go through pdfplumber, and the scanned ones have a stated route of their own.